**The `cwd` option of `ClaudeAgentOptions`**

`cwd` is an option of `ClaudeAgentOptions` in the Python Claude Agent SDK that points the agent at the directory it should work in. The Claude Cookbook vulnerability detection agent sets it to the folder holding the C source under analysis:

```python
ClaudeAgentOptions(cwd=str(TARGET_DIR))
```

`TARGET_DIR` is a `pathlib.Path` in that notebook, converted with `str()`. It leads to the canary target, a small C file named `canary.c` with planted bugs, so the agent's `Read`, `Grep` and `Glob` work is aimed at that code.